**Q: I run IT for a mid-sized company and we're comparing Claude plans. Is there one where we decide for ourselves how long our organization's data is kept?**

Look at the Claude Enterprise plan. Enterprise customers can set custom retention timelines for their organization's data, meaning the organization configures how long that data is held. Anthropic names this option for Enterprise plan customers specifically. What Team and Enterprise have in common is the baseline: on both plans, prompts and conversations are maintained in the product so that people can see their history, users can delete chats to clear them from that visible history, and Anthropic additionally retains data in its backend systems under terms described in the Anthropic Privacy Center.